**How long can a path regex be in a Claude Tag domain entry?**

A regular expression that narrows a Claude Tag allow or block entry to certain paths can run up to 1,024 bytes and needs at least 1 byte. A short one like `^/docs/` fits easily, while a generated expression that joins many alternatives may exceed the maximum. The Claude Tag API (in beta, for Claude Enterprise organizations only) rejects an out-of-range expression with a `400` that has no error code. The limit is checked per pattern in `path_patterns`.